Status beta, models all: a single row of support information is shared by Claude Models on Google Cloud (Anthropic managed), Claude Platform on AWS and the Claude API. A developer comparing those three platforms for running Claude agents in cloud sandboxes (per-session Linux containers) finds no difference in listed status or listed model coverage. The API described by that shared row is the Managed Agents API.